Before a manufacturer connects its Amazon S3 bucket to a Claude-based maintenance-manual assistant, its engineer starts collecting screenshots of the bucket's settings. She wonders how Anthropic could check those settings at all.

The Enterprise Frontier Safeguards (EFS) customer-held bucket template includes an IAM role for that purpose. The verify role, `anthropic-efs-${RoleDigest}-verify`, serves "Test setup" and later checks.

Its `ReadBucketConfiguration` statement lets it read settings that include location, versioning, lifecycle, encryption, public access block, ownership controls, Object Lock, replication, inventory and the bucket policy. Two further statements allow `s3:GetBucketTagging` for the bucket's tags and `s3:GetIntelligentTieringConfiguration` for its Intelligent-Tiering configuration. The role can list inventory reports under `inventory/` and `safeguards-data/inventory/`, and it can call `kms:DescribeKey` on the KMS key that encrypts the bucket.

These grants give Anthropic's verifier direct read access to the settings in the engineer's screenshots.